The deployment script for a wedding planner's vendor directory treats every "forbidden" response alike: it alerts someone to fetch a fresh credential. Sometimes that helps and sometimes it doesn't.

Setup for an MCP tunnel in Claude Enterprise returns 403 for different reasons, so the script should read the message:

| 403 message | Action |
| --- | --- |
| `Permission denied` | Run setup with a new setup token. You stored another API key, or your plan or compliance configuration rules out tunnels. |
| `Tunnel management API is not enabled` | Contact your Anthropic account team. |
| Anything else | Check each restriction that your organization uses, because a new token doesn't help. |

In the last case, the IP allowlist and Tenant Restrictions take the same fixes as the `HTTP 403 Forbidden` error. After correcting a restriction, run setup again.